The `stop_details` field of a Claude Messages API response names the policy category when safeguards block a compaction summary, provided a category exists. This applies to threshold compaction, the beta feature (`compact_20260112` edit, header `compact-2026-01-12`) that summarizes older context at a token threshold. With `pause_after_compaction` on, a blocked summary ends the response with the stop reason `refusal`, and the original messages need to be kept. The Java and PHP SDKs spell the field `stopDetails`, and the C# and Go SDKs spell it `StopDetails`.